A medically incorrect statement in a clinical note is extracted exactly as the note has it, and a detail the note never states stays `null` even if the model "knows" it. Both instructions follow from one principle: only the note counts as a source of truth, and clinical knowledge acquired in training may not be used. Anthropic's clinical-note-extract skill, in the anthropics/healthcare GitHub repository, has Claude remind itself of this principle before it reads the note.